**We get a steady pile of NDAs and I'd love a quick first sort before anyone reads them closely. Can Claude's Legal plugin do that, and what would the sort look like?**

It can, through this command:

```
/triage-nda
```

The Legal plugin's marketplace listing describes `/triage-nda` as rapid pre-screening for incoming non-disclosure agreements. It categorizes them into three groups: standard approval, counsel review or full review. NDA triage is one of the workflows that the plugin lets you configure to your organization's playbook and risk tolerances. The listing also says that all outputs should be reviewed by licensed attorneys, which covers these categorizations too.